Two colleagues on a mobile team lose access to a model in Amazon Bedrock at the same moment. One Claude Code session moves to another model, while Leo's returns an error. He had launched with `--model` set to a specific Opus version, and he has no fallback model chain configured.

Without such a chain, Claude Code lets the request fail in cases that include these:

- The session runs on a pinned model or an application inference profile ARN.
- The session is still on the specific Sonnet or Opus version it started on, such as through `--model`.
- `/model` was last set in this session to a specific non-default Sonnet or Opus version, such as Opus 4.8.
- None of the models Claude Code tries is available.

Leo's session fits the second case. He can run `/model`, highlight a usable model and press `s`.